# Decision guide: where and how to set a Claude spend limit

An administrator who wants to cap metered spend first needs to know the organization's type and what the cap should cover. The API route is Set Spend Limit (`POST /v1/organizations/spend_limits`), a method in the Claude API's beta organization API. Its `scope` body parameter names the target of the limit.

**If the organization is Claude Enterprise**

- To cap one member, call the API with the scope `{"type": "user", "user_id": ...}`, where `user_id` is the member's tagged ID.
- To change a default for a seat tier, a group or the whole organization, go to claude.ai. Those defaults are configured there, and `user` is the only scope that Claude Enterprise sets through this method.

**If the organization is Claude Console**

- To set a limit at the organization level, send the scope `{"type": "organization"}`.
- To cap a single workspace, send `{"type": "workspace", "workspace_id": ...}` with the workspace's tagged ID.
- Both kinds of limit are monthly, and both always carry an amount.
- Setting them through the API is in an early access preview. Access is requested by contacting your Anthropic account team.

**Combinations that fail**

Mixing the two lists produces HTTP 400. A Claude Enterprise organization that sends an `organization` or `workspace` scope gets that status, and so does a Claude Console organization that sends a `user` scope.

| Organization type | Scopes set through the API | Condition |
|---|---|---|
| Claude Enterprise | `user` | Seat-tier, group and organization defaults are in claude.ai |
| Claude Console | `organization`, `workspace` | Early access preview; monthly; amount always present |